A chief of staff at a software company has watched earlier workplace tools sit unopened after launch. Before proposing an AI assistant for every employee, she wants an example of a large firm whose staff actually used one, and she wants to know how fast that happened.

Anthropic's case study of Jamf gives her one. Jamf is a large North American software company that manages and secures Apple devices for more than 70,000 customers worldwide. To bring AI to its entire workforce, it chose Claude Enterprise, a tool any employee could pick up on day one, and procured it through AWS Marketplace. According to the case study, Jamf reached 89% active usage among licensed employees within eight weeks of the company-wide launch. The percentage counts licensed employees, so she should cite it with that condition.